`pause_turn`, when it leaves a call to the Claude API's advisor tool (beta) pending, is answered with the paused assistant message itself. Append that message to `messages` and keep the advisor's `server_tool_use` block, the executor model's request for guidance from the advisor model. Neither a user message nor a `tool_result` block is required. The API runs the pending call and carries on with the executor's turn in the new response. A resumed turn may end in `pause_turn` once more, and the handling is then the same step repeated.